**`CLAUDE_CODE_ENABLE_TASKS` in the Claude Agent SDK for TypeScript**

`CLAUDE_CODE_ENABLE_TASKS` is an environment variable that was added in version 0.2.19 of the Claude Agent SDK for TypeScript, and it was listed as an addition again for version 0.2.20. Setting it to `true` opted an application into what those releases called the new task system.

```
CLAUDE_CODE_ENABLE_TASKS=true
```